Staff recognize and follow a policy more easily when it uses their words, so Claude Academy's nonprofit tutorial starts the draft from their anonymous check-in answers. Those answers go into the organization's Claude account with a prompt containing these fixed rules: "no client health or disability records; human review before anything external; no impersonation; no personal AI accounts for work." Because an Owner governs the account, using it ahead of the policy's signature is fine, though Owner and signer review the output together before adopting it. Claude's draft covers decision 2, the encouraged, ask-first and not-permitted lists, and decision 5, tools and connectors.